Inference hooks file checks (beta, Claude Enterprise) let an AI security server allow or deny uploads in claude.ai chats and projects. Other products and screens aren't checked, or aren't always checked. Those are Claude Code, Cowork, cloud sessions (including a chat that continues as one), the new version of projects, the Files API, Claude Tag, and Claude in Chrome.